A "record", as Claude for Manufacturing's shared reply rules define it, is a handoff to another skill or a store. It can be a contract payload (a downtime record, a geometry estimate), a register row, a pulse day record, a supplier bid record, a selection record or a sourcing-event row. Skills never paste one into the reply as a raw YAML or JSON block. The person can always ask for the raw record, for example with "show me the YAML", and it is then printed.